**TestDino example prompts**

The TestDino Plugins README illustrates the TestDino MCP server with natural-language prompts covering runs, failures, flaky tests, debugging, manual test cases, releases and per-run updates. Among them:

```text
Show test runs from the last hour
List failed test cases from the latest run
Find flaky tests in TestDino from the last 3 days
Debug the failing test case "visual.spec.js" in TestDino
Create a manual test case in TestDino for checkout
List releases in TestDino for project xyz
Mark TC-156 as passed in RUN-12
Assign TC-156 in RUN-12 to alice@example.com
```

The last two act on one test case inside a specific run.